Dumping the outgoing request headers was the last debugging idea left for an engineer at an antiques auction house. The Go service has Claude write lot descriptions, and the Claude API's side of each request never links up with the service's own trace. The dump shows nothing that identifies a trace at all.

The header that should be there is `traceparent`. It is what allows API spans, the records of the Claude API's part of a request, to join the caller's trace. The Anthropic Go SDK sends `traceparent` only when a propagator is registered, a propagator being the OpenTelemetry component that writes trace context into headers. OpenTelemetry for Go ships with none registered by default, so the application adds one during setup:

```go
otel.SetTextMapPropagator(propagation.TraceContext{})
```

The `propagation` package is imported from `go.opentelemetry.io/otel/propagation`, and `otel` from `go.opentelemetry.io/otel`.